**Never made a CA by hand before. Where do I run it and what files should I end up with, for "Your own CA" on a Claude Enterprise MCP tunnel?**

Start in a new, empty directory, with OpenSSL 3, in bash or zsh. The certificate authority (CA) that you create is for this tunnel only.

```bash
(umask 077; openssl req -x509 -newkey ec -pkeyopt ec_paramgen_curve:secp384r1 \
  -pkeyopt ec_param_enc:named_curve -nodes -sha384 -days 1825 -keyout ca.key -out ca.crt \
  -config <(printf '%s\n' '[req]' prompt=no distinguished_name=dn x509_extensions=ca \
    '[dn]' 'CN=MCP Tunnel CA' '[ca]' basicConstraints=critical,CA:TRUE,pathlen:0 \
    keyUsage=critical,keyCertSign,cRLSign subjectKeyIdentifier=hash))
```

Two files result: `ca.key`, the private key, and `ca.crt`, the certificate, valid for 1825 days. Don't substitute your company CA, because anyone who can read the namespace's Secrets (Kubernetes) or `data/` (Docker Compose) can read a CA key in the deployment. The next step is adding the CA to the tunnel with an Owner.